# How to run the receipts check in month-end-prep

Step 5 of month-end-prep, the reconciliation skill in Anthropic's Small Business plugin (GitHub repository anthropics/knowledge-work-plugins), finds expenses that have no supporting receipt. The skill gives Claude this procedure.

**1. Start with the ledger.** An attachment on a transaction counts as a receipt on file. Each ledger reports attachments through its own field:

- QuickBooks uses `AttachmentCount`.
- Xero uses `has_attachments`, which is returned only when the request sets `include_line_items=true`.
- Zoho Books uses `has_attachment` on invoices and expenses.

**2. Look in the receipts folder.** When the Desktop connector is available, Claude asks the user for the folder path, which defaults to `~/Documents/Receipts`, and scans it for the month being closed.

**3. Match the remaining expenses.** This applies to every expense above 25, in the business's currency, that has no attached document. A receipt file matches when its amount is within ± 0.50 of the expense and its date is within 3 days.

**4. Label the outcome.** A matched expense is noted as "receipt on file". An unmatched one is flagged as "missing receipt".

**5. Hand the list to the user.** For each missing receipt, the user can supply the file or mark the item "receipt not required". A recurring auto-pay that comes with no receipt is the skill's example of such an item.

The procedure changes when there is no Desktop connector. In that case the skill tells Claude to ask the user to confirm which expenses they have receipts for, and not to skip the step silently.